**Q: Nobody outside my team can message our agent. So how could an attacker influence it at all?**

Through the content its tools return. In Claude Managed Agents with async tools (beta), the agent calls tools from scripts, and a tool's result can carry text you don't control: a ticket, an email, a fetched page. A script can pass that text along to the agent. Someone who can influence the text might try to redirect the agent with it, which is called indirect prompt injection.

Open calls add a second hazard. While a call is still open, the agent might mistake such outside text for that call's result. An email worded like a sign-off could be read as the answer to a pending approval. Treat tool output as untrusted, whoever has direct access to the session.